To help Claude do better at a specialized task, the relevant instructions, scripts and resources can be collected in a folder that Claude loads dynamically. A team on Claude Enterprise with a specialized kind of work is the sort of group this serves, which is why the feature belongs in user training. Folders of this kind are called Skills.